"If I only rename it, do I lose the rest?" asks a developer at a veterinary clinic chain. Claude reaches the appointment system from Slack with a stored key, and she plans to resend every setting to be safe.

The key is a credential in a Claude Tag Bundle, which holds credentials for outside services. The Claude Tag API, in beta for Claude Enterprise organizations only, updates a credential to rotate its secret or to change its name, hosts, or paths. Any field that she leaves out keeps its value, so a rename doesn't require the hosts or paths again.

Lists work differently. A list that she sends replaces the stored list, so a hosts list with one entry leaves the credential with that one host. Some updates, such as adding a host, must also carry the secret. Her Enterprise Admin API key needs the `write:claude_tag` scope.